**Push or pull for tracking outcome progress in Managed Agents: which ones exist?**

Both do. An outcome in Claude Managed Agents (beta) is a task that a separate grader scores against your rubric, and its status is visible in two places.

Streaming: watch the session's standard event stream (`sessions.events.stream`) for `span.outcome_evaluation_end`. It arrives when the grader finishes an iteration and carries `outcome_id`, `iteration`, `result`, `explanation` and `usage`.

Polling: retrieve the session, in Python with `client.beta.sessions.retrieve`, and read `outcome_evaluations`, whose entries give an `outcome_id` and a `result`.

A client that already consumes events can add one handler, while a scheduled job can poll. When streaming, remember that a `needs_revision` result means the agent is starting another iteration.